`claude_tag` is the `product_surface` value, or product identifier, that the Compliance API gives to Claude Tag sessions started in Slack. The remote session endpoints at `/v1/compliance/apps/sessions/remote` return them in both hosting arrangements: in the cloud in Anthropic-managed environments, or on a self-hosted runner pool. Coverage of Claude Tag is in beta, and the endpoints are restricted to Claude Enterprise organizations.